`InputJSONDelta` is the delta type in the Anthropic PHP SDK that carries tool input while a Claude API response streams. Reading `$event->delta->partialJSON` on it lets an application show that input as it arrives. The property name has `JSON` in capitals. For running the tool, the parsed input comes from `MessageAccumulator` and must be validated, since invalid JSON comes back empty.

```php
foreach ($stream as $event) {
    if ($event instanceof RawContentBlockDeltaEvent && $event->delta instanceof InputJSONDelta) {
        echo $event->delta->partialJSON;
    }
}
```